Why trim instructions that seem harmless to leave in? Whatever Claude needs for a task has to fit in one shared context window. That includes the request being answered, the prior conversation, the system prompt, and the names and descriptions of the other available Skills. An Agent Skill is one more occupant of that window, so its tokens come out of a common resource. This sharing is the reason that conciseness is a core principle of Agent Skill authoring.